**On-call note: replacing the service account behind an agent launcher**

*System.* A launcher running on Google Cloud creates Managed Agents sessions and deployments (agent work with scheduled runs) on Claude Models on Google Cloud (Anthropic managed). It uses the platform's beta TypeScript client, `new AnthropicGoogleCloud()` from `@anthropic-ai/google-cloud-sdk`.

*How the launcher signs in.* The client reads Application Default Credentials, which on Google Cloud resolve to the attached service account. A key file named in `GOOGLE_APPLICATION_CREDENTIALS`, service account impersonation, or Google's Workload Identity Federation would work as well.

*Before the swap.* Grant `roles/claude.user` on the project to the new account.

*If the launcher logs a 403 afterwards.* The response can originate at Google. Verify that the project has `claude.googleapis.com` enabled, then verify that the calling identity has `roles/claude.user` or `roles/claude.admin`. A call to an organization-level route (a path beginning `/v1/organizations/`) needs `roles/claude.admin` specifically.

*What the swap leaves running.* The platform checks access when a session or deployment is created and not while it runs. Revoking the old account therefore halts nothing that it started, and its deployments continue their scheduled runs without re-checking the creator.

*Retiring the old account's work.*

1. Send each running session a `user.interrupt` event with no other event alongside it.
2. Wait for `idle`, then archive or delete the session.
3. Pause or archive each deployment.

*Platform limit to remember.* MCP tunnels aren't available on this platform.